**Create a Credential URL on Google Cloud (Anthropic managed)**

Google Cloud (Anthropic managed) exposes the Managed Agents beta's Create a Credential call, which stores a credential in a vault, at `claude.googleapis.com`. The POST URL carries the project ID and the workspace ID in its path, with `locations/global` between them. After the workspace comes `/invoke`, and then the regular Claude API path `/v1/vaults/$VAULT_ID/credentials`.

```
POST https://claude.googleapis.com/v1/projects/$ANTHROPIC_GOOGLE_CLOUD_PROJECT/locations/global/workspaces/$ANTHROPIC_GOOGLE_CLOUD_WORKSPACE_ID/invoke/v1/vaults/$VAULT_ID/credentials
```